Supporting storytelling and helping clients make better investment decisions are the purposes that Capital Group's marketplace listing gives for its client-ready charts. These charts can be viewed and also downloaded through the Capital Group plugin for Claude, provided that the user has a Capital Ideas Pro account with Capital Group.